When a sales rep leaves, a CRM administrator wants a script that hands the rep's recorded conversations in Zoom to a new owner, removes a few test entries, and adds missing ones from old meetings. She needs to know which permission covers those changes.

The Zoom plugin's classic OAuth scope list (`classic-scopes.md` in the anthropics/knowledge-work-plugins repository) ties them to `iq_conversation:write` and `iq_conversation:write:admin`, two scopes, or named permissions, in the Zoom IQ group. Both are associated with these write APIs:

- Add conversation by file id or download url.
- Add conversation by meeting record url or meeting UUID.
- Update conversation host id to new host id by conversation id
- Delete conversation by conversation ID

The host ID update handles the handover, and the meeting UUID route covers the old meetings. Each of the four also has a version marked [Deprecated].